**Q: My understanding is that datapack-builder favors the Base Case over the Management Case for actual investment decisions. Is that correct?**

Correct. For EBITDA normalization, the datapack-builder skill in Anthropic's investment-banking plugin recommends the Base Case for investment decisions. It includes only clearly non-recurring items, applies higher scrutiny to recurring "one-time" charges, and excludes speculative adjustments, which makes it more conservative and defensible to an investment committee. The Management Case works differently. It includes all adjustments that management proposes and accepts the company's own definition of "non-recurring", so its EBITDA adjustments are more aggressive. The skill uses it for understanding management's view.